**Handling the stand-in update in conversation history**

The stand-in progress update is the `thinking` block that can close a Claude API response which stopped on `max_tokens`, `model_context_window_exceeded` or `stop_sequence` shortly after a tool call or result (beta; supported models such as Claude Fable 5.2). To continue, keep it where it is:

1. Send the assistant message back unchanged.
2. Add a `user` message with one `tool_result` for each `tool_use` block in that assistant message.

The block does not occur when Resumable Messages is on.